Letter case matters when a Terraform configuration for a Managed Agents agent on Amazon Bedrock lists custom tools as included or excluded URL sources for `web_fetch`. Matching is exact, so the placeholder names `find_links` and `Find_Links` count as two different names. In `anthropic_beta_bedrock_agent`, from the Anthropic Terraform provider, the string being compared is `name`, which each entry of `only.tools` or `except.tools` under `web_fetch.url_sources.client_tool_results` must include.

```terraform
client_tool_results = {
  except = { tools = [{ name = "find_links" }] }
}
```